Once a cron-scheduled deployment in Claude Managed Agents (beta) is finished for good, it can be retired so that its schedule halts and it can no longer be modified. That step cannot be walked back, so a developer who might want the schedule again should pause the deployment instead, because pausing is reversible. The permanent retirement is ArchiveDeployment, called with `POST /v1/deployments/{deployment_id}/archive`.